**Reply-prompting text needs a wait call**

Anthropic's recommended reply-prompting text for Claude API async tools, which asks Claude to respond to an unanswered user message, is appended to the answer to a `wait` call. If the user's message arrives while Claude is calling other tools, no wait call exists to answer and the text has no place to go. On models that support async tools, Claude's reply then often doesn't reach your application. When the message can wait, keep it until Claude calls only `wait` or ends its turn.